Full tool definitions are not what the search handler sends back in the Claude Cookbook's Python recipe for client-side tool search with embeddings, published November 24, 2025. When Claude calls the `tool_search` meta-tool, every match is returned as a short block naming the tool, such as `{"type": "tool_reference", "tool_name": "get_stock_price"}`. These name-only content blocks are called `tool_reference` blocks, after the value of their `type` field.